Cowork tasks are the form your conversations take when you run the Claude for Government Web import into Claude Desktop and your organization's settings don't give you Chat at that moment. If Cowork is also off, the imported conversations don't appear in the sidebar, so ask your administrator for Cowork. Claude Desktop versions earlier than 1.28929.0 always import the conversations as Cowork tasks.